A production scheduler hears that a report will run at 4am with nobody watching, and that it suggests moving jobs around. He worries he will arrive to find his plan changed.

It won't be. The morning-plant-pulse skill in Anthropic's Claude for Manufacturing plugin builds the overnight production report, and it has no approval gates by design. An approval gate is the pause where a person says yes before something is applied or written. This chain of skills needs none, because it is read-only and writes to no system of record, and that is the whole reason it can be scheduled. Anything that would need a gate does not belong in the chain. The reschedule proposals it produces are therefore drafted for the scheduler and never applied; the decision to move a job stays with him.